To get a Claude connector onto the updated URL after its provider changes the endpoint behind a Connectors Directory listing, expect to sign in to the service again. An older connector does not switch over by itself; it stays on its original endpoint. The fix is a remove-and-re-add: remove the connector you have, install it afresh from the Connectors Directory, and complete the authentication prompt that Claude shows.